**Weekly job, fires Mondays. It was paused from Friday to Wednesday. When does it run after I resume it?**

It runs the following Monday. When you unpause a scheduled deployment in Claude Managed Agents (beta), the schedule resumes at the next scheduled occurrence. The Monday trigger that fell inside the pause is skipped, because missed triggers are never backfilled. Unpausing also clears the deployment's `paused_reason` field.

In the Python SDK:

```python
client.beta.deployments.unpause(deployment.id)
```

If you need that week's work done before next Monday, start a manual run, which creates a session right away outside the schedule:

```python
run = client.beta.deployments.run(deployment.id)
```